**Q: Where do I click to let Claude Tag reach one public hostname, no key involved? And if a channel has two bundles, which one's domains count?**

Add a domain entry, which allowlists one hostname, with no credential attached, for every channel a bundle applies to. A bundle is a named set of access such as connectors, repositories, and domain entries.

In **Organization settings > Claude Tag**, under **Claude's access**, open the bundle from the **Bundles** tab. Under **What's in it**, click **Add** and choose **Domain**. For a single workspace or channel, open that place's page from the **Channels** tab, click **Add** under **Claude's access**, and select **Domain**. Fill in the dialog and click **Add**.

When more than one bundle applies to a channel, the entries of all of them apply.